**`offline_access` and connections that lack it**

`offline_access` is the scope that a Linked billing customer approves to give their connection a refresh token. Without that approval, the connection has none. To get a new access token for such a connection, have the customer approve again with the same `scope`, and don't unlink. One case differs: a repeat approval leaves the earlier access token unrevoked, so if a token leaked, unlink the customer before they approve. Claude Platform OAuth, which includes Linked billing, is a beta service.